**Can a role be limited to one page of an admin area?**

An admin in a Claude Enterprise organization can't let a custom role edit one Billing setting while locking the rest, because admin permissions apply to entire areas and not to single pages or settings. The choice is made once per area on the role's Permissions tab. Hiding the area from the member's organization settings calls for "No access." Letting the member read everything there without editing calls for "Can view." Allowing both reading and changing calls for "Can manage."